A newsroom manager has three freelance editors who all work every week, each on different days. To save money, she plans to pass one Claude Enterprise seat among them: Monday to Ana, Wednesday to Luis, Friday to Sam, then around again.

Seat reassignment on Claude Enterprise plans isn't designed for that. It is meant for normal team changes, such as a user joining, leaving or changing roles, not for rotating one seat among several active users. Each seat belongs to one named individual, and only that person may use it.

To give all three editors access, the manager needs each of them assigned their own seat. If Ana later leaves and a new editor replaces her, handing Ana's seat to the newcomer is the kind of change that reassignment exists for.